# Nested subagents in Claude Code

A subagent in Claude Code is a specialized assistant that does a task in its own context window and hands a summary back. Subagents can also delegate. Out of the box, one subagent may start further subagents, and the chain can reach three layers beneath the main conversation.

Nesting fits a delegated job that breaks into parallel pieces once it is under way. A typical case is a reviewer subagent that finds several issues and sends out one verifier for each finding.

## The bottom layer

Delegation happens through the `Agent` tool. When a subagent sits at the depth limit, Claude Code leaves that tool out, so the subagent carries out the work itself and sends back a single summary. Forks, the subagents that don't start from a fresh context, are treated differently. A fork at the limit still has `Agent` in the tool list it inherited, but calling it produces an error and no new subagent starts.

## Where reports go

In an interactive terminal session, you receive only the top-level subagent's summary. A subagent that launches background subagents holds off finishing until their results come in. Under `claude -p` and the Agent SDK, the spawning subagent waits only for nested subagents running in the foreground. If a background one is still running after its spawner ends, its report goes to the main conversation.

## Watching the tree

The terminal's subagent panel, under the prompt input, draws nested subagents as a tree. Any row whose descendants are still in the panel carries a `(+N)` count of them. Opening a row displays that subagent's siblings and direct children, along with a path leading back to `main`.